**Knowing when to hide the spinner**

A real-estate site lets sellers request a draft listing written by Claude. The page shows a spinner while the work runs, and the developer needs a signal to remove it. Her current Python loop on the Messages API makes that decision itself:

```python
if response.stop_reason == "end_turn":
    break
```

After a move to Claude Managed Agents (beta), she no longer decides when the loop is done. The session, which holds the conversation server-side, emits a `session.status_idle` event when the agent has nothing more to do. Her code watches the session's event stream for that type:

```python
for event in stream:
    if event.type == "session.status_idle":
        break
```

Here `stream` comes from `client.beta.sessions.events.stream(session.id)`, opened in a `with` block. When the loop exits, the site can hide the spinner.